The Compliance API chat endpoints, such as Get chat messages, retrieve a chat in the unified Claude experience, including the part that ran in the cloud. For Claude Enterprise organizations, the remote session list also returns the sessions such a chat continues in, with `product_surface` set to `cowork_remote`. Exporting chats and remote sessions together thus captures most of that work twice. Both records should be kept, since each can hold content the other lacks. For instance, the chat's `files` lists attached files and long pasted text that remote session user messages leave out, usually with no sign that they exist.